Pre-built Agent Skills save a Claude API developer from writing and uploading a Skill for common office documents. Anthropic provides four, each with a fixed `skill_id`: `pptx` for PowerPoint, `xlsx` for Excel, `docx` for Word and `pdf` for PDF. To use one, add an entry with its `type` and `skill_id` to `container.skills` in the Messages API request. The same request must include the code execution tool, since the Skill runs in that tool's container.